A moving company's quote assistant reasons, calls an inventory tool, and then the customer types "add the piano." The developer wants to know whether that typed reply throws away the reused conversation history.

In Claude prompt caching, the answer for non-tool results sent to a request with thinking depends on the model. Thinking blocks, which hold Claude's reasoning, are preserved by default on every Claude Fable and Claude Mythos model, on Claude Opus 4.5 and later Opus models, on Claude Sonnet 4.6 and later Sonnet models, and on Claude Haiku 5.5. On these, the messages cache remains valid.

Other models strip all previously cached thinking blocks from context, and the messages that follow those blocks are removed from the cache. The tools and system caches stay valid either way. Running the assistant on Claude Sonnet 5.6 keeps the history cached after the piano message.